**Exercise: deriving refusal model lists by subtraction in Python**

Several platform lists for Messages API classifier refusals (responses whose `stop_reason` is `refusal` because a safety check declined the request) are easiest to remember as the Claude API's twelve models minus a few. The sets below hold display names, not request IDs.

```python
CLAUDE_API = {
    "Fable 5.2", "Fable 5.1", "Fable 5",
    "Mythos 5.2", "Mythos 5.1", "Mythos 5",
    "Opus 5.6", "Opus 5.5", "Opus 5",
    "Sonnet 5.6", "Sonnet 5.5", "Haiku 5.5",
}

google_cloud = foundry_anthropic = CLAUDE_API
bedrock_runtime = CLAUDE_API - {"Mythos 5"}
foundry_azure = {
    m for m in CLAUDE_API if not m.startswith(("Fable", "Mythos"))
} - {"Opus 5.6"}

assert len(google_cloud) == 12
assert len(bedrock_runtime) == 11
assert len(foundry_azure) == 5
```

**Subtract nothing.** Claude Models on Google Cloud, whether Anthropic managed or Google managed, and Microsoft Foundry (hosted on Anthropic) use the full Claude API list.

**Subtract one.** Amazon Bedrock (bedrock-runtime) drops only Claude Mythos 5. That model is also missing from Claude Platform on AWS and Microsoft Foundry (hosted on Azure), but Amazon Bedrock, Claude Models on Google Cloud and Anthropic-hosted Foundry list it.

**Subtract seven.** Microsoft Foundry (hosted on Azure) loses the three Claude Fable models, the three Claude Mythos models and Claude Opus 5.6. What remains is Claude Opus 5.5, Claude Opus 5, Claude Sonnet 5.6, Claude Sonnet 5.5 and Claude Haiku 5.5, so the hosting decides whether a Foundry deployment has five listed models or twelve.

The assertions confirm three of the sizes. Two platforms are not in the code: Claude Platform on AWS lists nine models, and Amazon Bedrock lists eight.